A game studio's writer tests dialogue prompts in the Claude Console and used to send colleagues links to good results. After the studio attached its own encryption key to the workspace, she can't look back at earlier tries or share them, and she suspects a browser fault.

The change comes from customer-managed encryption keys (CMEK) on Claude Platform. In a workspace that uses the customer's key, the Playground in the Claude Console has **History** and **Share** turned off. New prompts and responses also aren't saved in the browser. Clearing the cache or switching browsers is therefore not the fix, since the behavior follows the workspace. When she works in the Playground in that workspace, she should copy any prompt or response worth keeping into the studio's own files.